Last year a home solar installer sold only panels. Now it offers batteries, and car chargers are next. Its in-house message sorter, a traditional machine learning model, knows nothing about batteries, and the developer dreads another round of hand-tagging old emails just to add one label.

That dread is justified: once a traditional ML approach is established, changing it is laborious and data-intensive. Categories that are likely to change or evolve over time point toward Claude instead. Claude adapts easily to new classes, and to changed definitions of existing classes, without extensive relabeling of training data.

For the installer, the developer moves ticket classification to the Claude API. When chargers launch, a "charger problem" class is added, and when "billing" needs to cover battery leases, its definition is revised. Neither change calls for extensively relabeling the email archive.